Before a first write to a Claude IP allowlist, an operator should confirm that there is a way back in if the new list turns out wrong. The read response from the Admin API (beta) carries that information when the allowlist is on: the state has `type` set to `enabled` and an `admin_access` object, for instance `{ "type": "any_address" }`. With the allowlist off, the state is only `{ "type": "disabled" }`. The response field holding either shape is `enforcement`.